Working across Claude desktop, Claude Code, Claude.ai and third-party hosts is one advantage claimed for a hosted Model Context Protocol (MCP) server. Three more go with it: users install nothing and only add a URL; a single deployment covers every user, leaving upgrades in the developer's hands; and the server can handle redirects, the DCR auth flow and token storage, so OAuth works properly. These four points are why `build-mcp-server`, a skill in Anthropic's mcp-server-dev plugin, favors the remote streamable-HTTP model.